Marta runs a two-person bookkeeping practice and has spent a year teaching another AI assistant how she likes reports laid out. After switching to Claude on a Pro plan, she opens Settings and finds Memory listed under Capabilities. That placement means she has Claude's legacy memory experience. A "Generate memory from chat history" setting in the updated Settings layout signals the same thing.

She doesn't need to retype her preferences. Claude's built-in import flow brings memory over from other AI providers, and it works on the web and Claude Desktop. Her brother, whose employer has an Enterprise plan still on the legacy memory experience, can't do this, because memory imports aren't currently available for Enterprise plans on legacy memory. Imports are experimental, so Claude may not always incorporate everything she brings over.